**Following One Ticket Through a Claude Routing System**

A support request passes several points between the customer's first question and its resolution, and a team that routes tickets with Claude can attach a metric to each point. The metrics below are general ones that can be useful whether or not a large language model (LLM) does the routing.

**Before a ticket exists.** Some customers solve their problem through self-service options and never enter the routing system. The self-service deflection rate is the share of potential tickets resolved this way, and a higher rate indicates effective triage ahead of routing. The target is 20–30 percent, and top performers reach 40 percent or higher.

**At submission.** Time-to-assignment tracks how quickly a submitted ticket is assigned. Best-in-class systems often average under 5 minutes. Many aim for near-instantaneous routing, which LLM implementations make possible.

**At the first assignment.** Routing accuracy is the percentage of all tickets that reach the appropriate team or individual on the first try. Industry benchmarks often aim for 90–95 percent, although the figure can vary with the complexity of the support structure. The rerouting rate counts how often tickets must be reassigned after initial routing. Keep it below 10 percent; top-performing systems achieve 5 percent or less.

**At the first conversation.** First-contact resolution rate is the percentage of tickets resolved during the first interaction with the customer. Industry benchmarks typically fall between 70 and 75 percent, while top performers reach 80 percent or higher.

**When a higher tier is needed.** The escalation rate measures how often tickets move up to higher tiers of support. Strive for less than 20 percent, with 10 percent or less marking a best-in-class system. Lower escalation rates often point to more accurate initial routing.